**Q: What exactly triggers the `Refusing to execute batch script` error in the Python Claude Agent SDK? A teammate on Windows gets it and I don't.**

Two situations produce this `CLIConnectionError` on Windows.

In the first, the code sets `ClaudeAgentOptions(cli_path=...)` to a `.bat` or `.cmd` file. The `claude.cmd` shim from an npm install is a typical example.

In the second, the install has neither a bundled `claude.exe` nor a native one. An example is a source install on ARM64 Windows where the npm shim is the only `claude` on `PATH`.

Have your teammate look at `cli_path` first, and if it isn't set, check whether a bundled or native `claude.exe` is present on that machine.